A help-desk vendor routes everything, from ticket tagging to long troubleshooting write-ups, through legacy Claude Sonnet 4.6. Its developer wants to price each job on other models and needs to know the choices beyond Claude Sonnet 5.6.

The current Claude lineup has three more, priced here per million input / output tokens, with each model's reliable knowledge cutoff:

- Claude Fable 5.2: $8 / $40, adaptive thinking always on, June 2026
- Claude Opus 5.6: $4 / $20, adaptive thinking always on, October 2026
- Claude Haiku 5.5: from $0.10 / $0.50, adaptive thinking, June 2026

Adaptive thinking lets the model decide how much to think. All three have a 1M-token context window and a 128K-token maximum output on the synchronous Messages API, so those limits do not separate them. Claude Haiku 5.5 has the lowest starting price, worth testing for high-volume tagging.